**Resent output counts as input, not as output again**

A 4096-token response that gets truncated and is then fed back to legacy Claude Haiku 4.5 shows up on the bill in two forms: once as output when it is generated, and once as input when the second Claude API request reads it. No second output charge applies to those tokens. The Claude Cookbook notebook dated May 8, 2024 describes this billing for assistant prefill, meaning a request whose last message is the partial assistant text. Current models such as Claude Haiku 5.5 refuse that request with a 400.